**Writing down why a Claude tier is in or out of the grid**

After a team decides which Claude model tiers are cost-plausible for an eval-driven cost search, it writes down two things: the decision and what the decision rests on. The decision comes from the cost-plausibility screen, which weighs effort-matched cost projections and token-economy evidence for each tier. The place for this verdict and its basis is the search's pre-registration.